**Turning an external OIDC identity into an Anthropic token**

An identity that comes from an external OIDC provider needs an authorization rule to bind it to Anthropic. That rule carries match conditions and evaluates them, and then it mints an OAuth access token for the target it resolves, such as a service account. The Claude API calls this a federation rule and models it as the `FederationRule` object, which has the `type` value `federation_rule` and is the object that Archive Federation Rule sends back.